Years of habit tell a municipal permit-review team to remove a failed release and try again. Their agent runs on self-hosted Claude Managed Agents, and they are reinstalling its sandbox chart because Google Kubernetes Engine (GKE) removed Agent Sandbox `v1alpha1`. Here that habit does damage: `helm uninstall` deletes the network policies of the sandboxes.

After a failed install, fix the cause and repeat the whole reinstall step. Two flags apply in specific cases:

* `--server-side=false` belongs on `helm install` when you use Helm 4 and the first install came from the release archive's Kustomize overlay.
* `--force-conflicts` is for a retry in which `.spec.replicas` is the only conflict.

The team uses Helm 4 and started from the overlay, so its step reads:

```bash
kubectl -n cma delete sandboxtemplates,sandboxwarmpools --all
kubectl -n cma delete secret -l owner=helm,name=cma
helm install cma kubernetes/chart --namespace cma -f cma-values.yaml --wait --server-side=false
kubectl -n cma rollout restart deployment
```